**How do I unblock a domain for my Claude Code cloud sessions?**

For an environment you own:

1. Open the environment for editing from the cloud scheduled task's form or from the environment selector where you start cloud sessions.
2. In the **Edit cloud environment** dialog, choose **Limited** under **Network access**.
3. Enter the blocked domain in **Allowed domains**, one domain per line.
4. Check **Allow package managers** if you also want the default allowlist.
5. Click **Save changes**. The next run picks up the updated allowlist.

Choosing **Full** instead of **Limited** gives unrestricted access. Skip these steps if your organization has the unified HIPAA configuration applied, which has its own network access procedure. An organization-shared environment is read-only in the selector and needs an Owner to change it.